**`sshHostSandboxUnavailable` and refused hosts in Claude Desktop**

`sshHostSandboxUnavailable` is a Claude Desktop configuration key for SSH remote sessions, in which Claude Code runs on a remote host. With the value `refuse`, Claude Code exits at startup if the sandbox that the organization's policy asks for isn't available on that host. The refusal doesn't leave the machine untouched. Claude Desktop still makes the connection and installs Claude Code on the refused host, and MCP servers and `SessionStart` hooks can run in the time before Claude Code exits. An admin shouldn't count on `refuse` to keep everything on the host inside the sandbox.